# Glossary: storage destination terms in Enterprise Frontier Safeguards

**Enterprise Frontier Safeguards (EFS).** A Claude Platform feature that is in beta. An organization uses it under its agreement with Anthropic, such as the Internal use only terms, the Commercial Terms of Service, and the Service Specific Terms.

**Customer-owned storage.** An Amazon S3 or Google Cloud Storage bucket that belongs to the organization and that a workspace can be set to use with EFS.

**Storage destinations.** The list in the Claude Console that shows each bucket's status. It is on the Data retention page (https://platform.claude.com/data-controls/retention), with **Organization** selected at the top. Six labels are possible: **Needs setup**, **Ready**, **Active**, **Failed last check**, **Draining**, and **Deleting**.

**`status.type`.** The Admin API field that reports where an Amazon S3 bucket is in its lifecycle.

**Needs setup.** The label that a bucket carries until **Test setup** passes. For Amazon S3, the matching `status.type` is `pending_configuration`, which means registered but not yet activated.

**Ready.** The label for a bucket that has passed **Test setup** and that no workspace uses. The Amazon S3 value is `available`.

**Active.** The label for a bucket that one or more workspaces are set to use, reported for Amazon S3 as `active`. Workspace use is what separates it from **Ready**.

**Failed last check.** The label for a bucket whose most recent check didn't pass.

**Draining.** The label for a bucket that a workspace used before and none uses now.

**Deleting.** The label shown while Anthropic finishes a delete of the storage destination, which can't be used in this state. An Amazon S3 bucket has no `status.type` value of its own for this. It reports `draining`, and the `removal_started` field, which becomes `true` once a delete has begun, marks the difference.